**Q: If I keep resending an old one-turn system message in my history, could Claude see it again five requests later?**

No. In the Claude Messages API, a turn-scoped system message (`clear_at: "next_user_message"`) becomes cleared as soon as a `role: "user"` message exists after it. A cleared message stays in the `messages` array, but it renders nothing and costs no input tokens. That holds on the request that first carries the later user message and on every request after it.

Resending it is the correct thing to do. The cleared message remains part of the conversation history, so send it verbatim: don't drop it, change when it clears, or rebuild it with a fresh timestamp or token count. Turn-scoped messages are in beta and need the `mid-conversation-system-clear-at-2026-08-21` beta header.